How long will the credits last? In Claude for Government, the answer rests on the combined spend of every active organization on the account, averaged per day across the trailing 7 days, a figure called the 7-day pace. The Analytics page turns that pace, along with any upcoming expiry it displays, into an approximate number of days called the runway estimate, found on the credit panel in the Self-managed tiers view. If expiry will arrive before spending uses up the balance, the runway says "until your credits expire".